A nurse manager is joining a study of a new implant and needs to know what her staff must learn and who may turn up to inspect their files. The quality assurance (QA) procedures in Section 10.8 of the clinical-trial-protocol skill, from Anthropic's anthropics/life-sciences GitHub repository, cover both questions.

QA starts with standard operating procedures (SOPs), written by the sponsor and by the site, and training on them is required. All investigators and coordinators attend the site initiation meeting. Training also covers the protocol, the electronic case report form (eCRF) system, and ICH-GCP good clinical practice, which is required for all study staff. Training on administering the intervention is listed too, especially for devices.

Audits come from two directions. The sponsor's QA department audits sites periodically, and the FDA carries out inspections, either for cause or routine. Sites keep their study files inspection-ready.